**Q: Our OpenTelemetry dashboards filter on `claude-code`, and sessions from the desktop app's Code tab have dropped off them. Did those sessions stop sending telemetry?**

A renamed service is the likely cause. Claude Code 2.1.332 (November 25, 2026) changed the default OpenTelemetry `service.name` of desktop Code tab sessions to `claude-code-desktop`, so a filter keyed on `claude-code` can miss them. You can fix this at either end. Update the filters to match `claude-code-desktop`, or set `OTEL_SERVICE_NAME` to keep the old name:

```
OTEL_SERVICE_NAME=claude-code
```

The rename applied to sessions in the desktop Code tab.